**When `group.actor` is null in Get Cost By Dimension**

`group.actor`, the identity behind a row's usage in the Claude API's beta endpoint `GET /v1/organizations/analytics/cost`, has a value only when `actor` is in `group_by[]`. Even then it is null for usage with no attributable identity. It is also null for the usage of users and federated identities when the reader is a member who can see only some workspaces. Distinct identities that the server cannot render read null as well, and each of them keeps its own row.